**Can a Claude Code permission rule look at a tool's arguments? I want to stop Opus subagents without banning subagents altogether.**

It can, as of Claude Code 2.1.178. That release added the `Tool(param:value)` syntax for permission rules, which matches on a tool's input parameters and supports `*` as a wildcard. Your case is the standard example. To block Opus subagents, the rule pattern is:

```text
Agent(model:opus)
```

Here `Agent` is the tool, `model` is the input parameter being checked, and `opus` is the value to match.